An event-planning startup runs its venue-research agent on Managed Agents. One engineer, used to the Messages API, keeps searching the agent definition for the place to switch reasoning on, worried that the agent compares venues without working anything out first.

No such place exists, and none is needed. Thinking, which lets Claude work through a problem before it answers, is always on in Managed Agents. The product sets the thinking configuration itself, and the agent definition has no `thinking` field. The engineer should leave it out of the definition.

His habit comes from a different product. In the Messages API, a request can carry a `thinking` parameter, such as `{"type": "adaptive"}`, or `{"type": "disabled"}` on models that accept that value. Those settings belong to Messages API requests and have no counterpart in a Managed Agents agent definition.